"Append-only" describes the shape that Messages API conversations need before a switch to Claude Sonnet 5.6, whose prefix check rejects changes ahead of a returned thinking block by default. Getting there starts with searching the code for edits to earlier turns; where a product such as the Claude Agent SDK manages the history, there might be nothing to change. Each edit found gets replaced, and instructions or tools, for example, can be changed without one. An MCP server whose tool list can change should have that list pinned.